To review the current diff or a pull request in Claude Code, the command is `/code-review`, with the form `/code-review <level> <pr#>` for a PR. A deep review in the cloud is requested with `/code-review ultra`. Since 2.1.223, leaving out the effort level means the most recently typed level is used again, and entering one, as in `/code-review high`, switches to it. That release also turned `/review` into another name for the same command.